An enterprise helpdesk agent has two slow tools. One gathers diagnostic logs. The other looks through an internal catalog and returns `tool_reference` blocks. The developer would like to tell Claude "still working" for both and deliver the output afterward.

Async tools on the Claude Messages API suit the log tool. The application answers first with a running result, a `tool_result` with `status: "running"`, and sends a late result for the same call when ready. Both follow the `content` rules of any `tool_result` block, with one difference: neither a running result nor a late result can contain `tool_reference` blocks.

The catalog tool therefore needs an ordinary answer. Let it finish, then send its `tool_reference` blocks in one final result that is the call's first result.